Copying a channel's ID out of Slack and sending it in an attach request is a mistake in the Claude Tag API (beta, available only to Claude Enterprise organizations). The API has its own ID for a channel, prefixed `slch_`, and you need to find it first. Check the audience too: the channel's members gain use of the Bundle (a named set of access) through Claude, which is why sensitive ones go on private channels only. With the Python SDK, the `slch_` value goes in `slack_channel_id`:

```python
client = anthropic.Anthropic()

target = client.beta.organization.claude_tag.bundles.targets.create(
    "capp_011CZkZjLP1cWxj5EtMmdgbq",
    target={"type": "slack_channel", "slack_channel_id": "slch_011CZkZmRt4vNq8sHbYw2KdX"},
)
print(target.id)
```